**I'm sizing a budget for a research agent on Claude Managed Agents that runs about ten hours and does perhaps 200 searches. What do I need to add up?**

Three items feed the list cost that a session budget limits. Model tokens are priced at the list price of whichever model served them. Web searches cost $10 per 1,000. Session running time costs $0.08 per hour.

For your estimate, 200 searches come to $2.00 and ten hours of running time to $0.80, so $2.80 accrues before any tokens are counted; add your expected token spend on top. The platform prices all of this continuously at public list rates, not at a contracted price. The budget amount is in cents, so a $20 cap is `"2000"`.